**Briefing: the Stack Overflow plugin in the Claude marketplace**

Among the plugins listed in the Claude marketplace on claude.com is one named Stack Overflow. Its page, at https://claude.com/marketplace/plugins/stack-overflow, carries the tagline "Access Stack Overflow's trusted content" and an "Add to Claude" link that opens in a new tab.

*Purpose.* The listing describes the plugin in one sentence: "Enables AI tools and agents to access trusted developer knowledge from Stack Overflow." That sentence names who uses the plugin, which is AI tools and agents. It also names what they reach through the plugin, which is developer knowledge, and it identifies Stack Overflow as the origin of that knowledge. The word "trusted" is the listing's own characterization of the content, and it appears in both the tagline and the description.

*Tools.* Under the heading "Tools", the page names three items that the plugin provides, in this order:

1. `so_search`
2. `get_content`
3. `answers`

All three names are written in lowercase. The first two, `so_search` and `get_content`, join their parts with an underscore, while `answers` is a single word. The listing gives these tools by name only.